Bundling the full report viewer with a committed `/claude-api build-eval` eval adds roughly 1 MB, and it is possible only under one condition: the viewer's files must exist on disk, which isn't guaranteed. The workflow therefore offers the copy only when it finds them. What gets copied in that case is `build-report.mjs` along with the `lib/` directory that belongs to it.